**Chatty question, sorry. I made one IAM policy that lets my app call Claude Managed Agents on Bedrock, and I was going to attach it to the role my sessions run as too. Does that cover it?**

Don't count on it, because the two roles need different permissions. One role signs the requests that your app sends to Amazon Bedrock. The other is the role a session runs as, which is the one named in the agent's `execution_identity` unless the session names another.

Claude Managed Agents, in beta on Amazon Bedrock, also has its own `bedrock:` IAM actions. Write a policy for each role from the permissions listed in [AWS's guide to Claude Managed Agents](https://docs.aws.amazon.com/bedrock/latest/userguide/claude-managed-agents-bedrock.html), which covers both the signing role and the session's role.